A paralegal at a software company keeps writing nearly the same reply whenever a colleague asks for a confidentiality agreement. The team already has approved wording, and she would like replies drafted from it. The `/respond` command in Anthropic's Legal Productivity Plugin generates a response from the templates that the team has configured for common inquiries. It takes the kind of inquiry as its argument:

```
/respond [inquiry-type]
```

Supported inquiry types include data subject request, discovery hold, vendor question and NDA (non-disclosure agreement) request, plus custom categories that the team defines. Her recurring message falls under NDA request. If another question keeps coming up and matches none of the named types, the team can define a category of its own. Because the command draws on configured templates, those need to be set up first, either as paths to template files or as inline templates in `legal.local.md`.